An email arrives for the developer of a theater box-office assistant. The finance manager at a client venue holds the Billing role in the venue's Claude organization, not the Admin role, and wants to know whether the word "administrator" in the integration notes includes her.

It does. Claude Platform OAuth defines an administrator as a member of a Claude organization with the Admin or Billing role. A Claude organization is an organization account with Anthropic, such as the one the venue links for billing. Holding either role is enough to fit the term, so the developer can reword the notes to say "a member with the Admin or Billing role."

This meaning applies only to Claude Platform OAuth, as do its other defined terms, and shouldn't be assumed elsewhere. Claude Platform OAuth is a Beta Service, and its behavior can change during the beta.